**Region, key and workspace ID for a file upload through AWS**

Three environment variables fill in this curl upload: `AWS_REGION` completes the regional URL, `ANTHROPIC_AWS_API_KEY` supplies the bearer token, and `ANTHROPIC_AWS_WORKSPACE_ID` becomes the value of the `anthropic-workspace-id` header.

```bash
curl https://aws-external-anthropic.$AWS_REGION.api.aws/v1/files \
    -H 'Content-Type: multipart/form-data' \
    -H 'anthropic-version: 2026-10-21' \
    -H "Authorization: Bearer $ANTHROPIC_AWS_API_KEY" \
    -H "anthropic-workspace-id: $ANTHROPIC_AWS_WORKSPACE_ID" \
    -F 'file=@/path/to/file'
```

This is the form that the Claude API's beta Upload File method, `POST /v1/files`, takes on Claude Platform on AWS.